A car rental company's voice assistant reads the supporting passage aloud after each answer. When a driver asks about the fuel policy, it recites the entire rental agreement.

The agreement was sent to `claude-opus-5-6` on the Claude Messages API as a `search_result` block, the content type that makes your own documents citable, with all its text in a single text block. A text block is the smallest unit that can be cited, so with everything combined, each citation's `cited_text` returns the full agreement. Dividing `content` into small, focused blocks gives finer citation boundaries:

```json
{
  "type": "search_result",
  "source": "https://example.com/rental-agreement",
  "title": "Rental Agreement",
  "content": [
    {"type": "text", "text": "Fuel: Return the car with a full tank."},
    {"type": "text", "text": "Mileage: Unlimited within the country."},
    {"type": "text", "text": "Late returns: A one-hour grace period applies."}
  ],
  "citations": {"enabled": true}
}
```

A citation can now cover the fuel clause alone, and the assistant reads one sentence.